The environment is the Claude Managed Agents (beta) concept that holds the choice of sandbox. It can specify a cloud sandbox managed by Anthropic, or a self-hosted sandbox that lives on your own infrastructure. Sessions, which are running agent instances that each perform a specific task, run in whichever kind of sandbox their environment configures.